**Q: New to this. A dialog popped up in my Claude Code terminal about a message from another session. What do the choices do, and what if I walk away?**

That dialog opens in an interactive terminal session when Claude Code's inbound default, the rule used when no `crossSessionInbound` value applies, holds a cross-session message for your approval. It shows the sender and a preview of the message.

**Approve** delivers that one message to Claude. **Deny** drops it, and dismissing the dialog drops it too. If you walk away and leave the dialog unanswered past the `dialogExpiry` deadline, Claude Code closes it and drops the message. The deadline defaults to five minutes. Background sessions with no terminal attached keep the dialog open longer.